**Briefing: who controls writes in Claude for Manufacturing**

Claude for Manufacturing is an Anthropic plugin in the `claude-plugins-official` GitHub repository. It bundles twelve skills for plant work such as quoting make-to-order jobs, diagnosing breakdowns and reporting the morning numbers. Its README labels it a reference implementation that is not actively maintained or monitored and is provided AS IS, without warranty. Several commitments in that README govern what the plugin may change.

**Approval comes before any correction.** The rule is worded "Nothing is applied without a yes." A correction to a plant's data passes through three stages: it is proposed, it is shown, and it is applied only on approval. The README treats coding a fix and applying it as two separate decisions, so a fix that has been coded still waits for its own approval.

**Reads and writes have separate limits.** Under the heading "Your data stays yours," the README says that skills read what they need for the run and write only what the user approves.

**Microsoft 365 starts out read-only.** The plugin uses the Microsoft 365 connector for documents, mail and the folder where scheduled exports land. That connection is read-only by default, so outputs are handed back as files and pages, and the user places them.

**Two dashboards are handled differently.** They are the exception to the hand-back pattern, and they live privately in the user's own Claude artifact store. The scheduled chain called Morning plant pulse, which runs `data-consolidate` and then `daily-production-report`, keeps its dashboard in that store and writes to no system of record. The README gives this as the reason the chain has no approval gates and is safe to run unattended overnight.